**With the Bota plugin, can I actually listen to the bit of the recording Claude found, right there in the chat?**

Yes. Results from the Bota plugin, which connects Claude to recordings made on your Bota device, show up in Claude as an interactive Bota card. The card gives you two ways to listen. Pressing Play lets you hear the exact moment that matched your question. You can also open the full transcript, which shows speakers and timestamps, and tap any line to start playback from that point. If you asked who proposed a new deadline, for example, you could hear the matching moment and then use the transcript to play what was said just before it.